Sensitivity label setup in Claude's Microsoft 365 connector is a separate sign-in for a Microsoft Entra administrator, who connects the tenant for sensitivity labels. It uses `openid`, `profile`, `User.Read` and `SensitivityLabel.Read` for two jobs: checking the administrator's role and reading the tenant's list of labels. It doesn't read files or email. The connector's own label checks need no permissions beyond those already in its permissions list.